An agent, as defined by the `config-guide` skill of the claude-tag-troubleshoot plugin (published in Anthropic's GitHub repository anthropics/claude-tag-plugins), is the unit of identity for @Claude, the assistant that responds when `@Claude` is tagged in a connected chat surface. The agent owns sessions. It also carries configuration of six kinds: the model, skills, plugins, default GitHub repos, default environment and custom instructions.